A help desk technician at a veterinary clinic chain changes a script, waits for Claude to finish a reply, checks the log, and sees no new complaint. The line of company text above the message box is still missing, so he can't tell whether his change did anything.

He is working on the status line in Claude Desktop on third-party (3P), the one line of organization text that an installed program prints. A quiet log proves little here, because Claude Desktop doesn't log every failure of the same kind. The same problem may have happened again without a fresh `sessionStatusLine` entry in `main.log`.

The reliable routine is to restart Claude Desktop after each fix and then search `main.log`, in the logs directory on the user's device, for `sessionStatusLine` again.